**Never found, or found at full price**

A stronger Claude model run at lower effort is often the least expensive setup, yet ordinary tuning handles it poorly. If the model is locked in from a default-effort comparison, later effort changes apply only to that model, so the cell stays invisible. If every model and effort pairing is evaluated, the cell shows up, along with a bill for many high-cost runs. Searching both levers jointly, one step at a time along the edge of acceptable quality, avoids each outcome. That procedure is called a staircase walk.